**Kept turns and the validity of their thinking**

"Kept turns" is the status of any messages appended to a conversation while background compaction, the Messages API beta also called async compaction, is still writing its summary. They stay in the history after the compaction block. The status comes with a caution for applications that send thinking blocks back on a model with preserved thinking: the thinking inside those turns is valid only as long as the conditions for kept thinking continue to hold.